**Other requests fail after signing in to read flagged messages**

If unrelated Claude Platform requests from your computer start failing after you signed in to investigate a Safety Case, check the active CLI profile. The sign-in that a Claude Console organization admin uses for message reads in the beta Safety Cases API switches the profile for all clients on that computer, and the new token is limited to flagged messages. The profile is named `flagged-messages`, its scope is `flagged_messages:read`, and it becomes active through this command:

```bash
ant auth login --profile flagged-messages --scope flagged_messages:read
```